Before each release, the developer of a travel-itinerary planner copies saved production chats into a test harness and continues them. The harness calls the Claude API through a separate account that isn't linked to the production one. With Claude Sonnet 5.6, the continued chats seem to have lost the reasoning behind earlier suggestions.

Thinking blocks, which carry the model's reasoning from earlier turns, are tied to an account on Claude Sonnet 5.6. They work only in the account that produced them or in a linked account. In any other account, the API drops them.

Replay each stored conversation through its original account, and record which account produced a chat when saving it. Replay code written for Claude Sonnet 5, Sonnet 4.6, Sonnet 4.5, Sonnet 4 or Haiku 4.5 needs this check when it moves to Claude Sonnet 5.6.